**Which `kubectl` commands show me the state of a Claude Enterprise MCP tunnel rollout? And do they differ if we use Argo CD instead of Helm?**

They are the same two commands for Helm, Argo CD and `kubectl apply`. Run them in this order once the change is deployed:

```bash
kubectl -n mcp-tunnel rollout status deployment/mcp-tunnel
kubectl -n mcp-tunnel get pods -l app.kubernetes.io/component=gateway
```

The first follows the rollout of the `mcp-tunnel` deployment. The second lists the pods labeled `app.kubernetes.io/component=gateway`, which is where you confirm that no old pod is left and that each new pod is Ready, meaning connected to Anthropic. With Helm, you can chain both after `helm upgrade` using `&&`. An install with another install name uses that name in place of `mcp-tunnel`.